**"No" for HIPAA**

A "No" in the HIPAA column of the Claude API feature eligibility tables means that the feature is not eligible under HIPAA readiness. An organization with HIPAA readiness enabled must not send protected health information (PHI) through it. The API can't be relied on to block the feature, unless the Details column says otherwise. For instance, the browser use tool is marked "No" for HIPAA, and requests that include it are not blocked.